Updating a mailbox's vacation response in the Zoom Mail API uses PUT, under the operation ID `update_mailbox_vacation_response_setting`. Reading it uses GET, under `get_mail_vacation_response_setting`, an ID that contains `mail` where the update ID contains `mailbox`. According to the partner-built Zoom plugin's Mail reference in Anthropic's knowledge-work-plugins repository, both requests go to `/emails/mailboxes/{email}/settings/vacation`.